An events coordinator at a trade association asks her developer for a staff dashboard. She wants to see who is present, fix misspelled names, let latecomers in from the lobby, and manage the speakers during the quarterly webinar.

In the Zoom Meeting SDK, people management is split across three cross-platform controllers, according to the singleton hierarchy guide in the Zoom plugin of anthropics/knowledge-work-plugins. The developer reaches each one from the meeting service after joining.

The attendee list and name fixes come from `IMeetingParticipantsController` (`GetMeetingParticipantsController()`), which covers the user list, rename, remove and roles. Latecomers are handled by `IMeetingWaitingRoomController` (`GetMeetingWaitingRoomController()`), which admits or denies users and holds waiting room settings. Speakers belong to `IMeetingWebinarController` (`GetMeetingWebinarController()`), which provides webinar-specific controls and panelists.

```cpp
IMeetingWaitingRoomController* waitingRoomCtrl = meetingService->GetMeetingWaitingRoomController();
```